**The grammar behind structured outputs, and what follows from it on earlier models**

When a Claude API request uses structured outputs, its JSON schema is compiled into a grammar. JSON outputs and strict tool use (`strict: true` on a tool) go through the same pipeline. Several practical rules for Claude Mythos Preview and models versioned 5.5 or lower concern that grammar and the output written under it.

*Optionality has a cost.* Each optional parameter roughly doubles a portion of the grammar's state space. A request that returns `Schema is too complex for compilation.`, or that reaches the limit of 24 optional parameters, is therefore fixed by marking parameters `required` where possible. For a field like a currency code that always has a sensible default, the schema can require it and Claude can supply the default explicitly.

*Unions are especially expensive.* Parameters written with `anyOf` or a type array such as `"type": ["string", "null"]` bring exponential compilation cost, and all strict schemas in a request may contain 16 of them in total. Converting an optional property into a required, nullable one removes an optional parameter but uses up one of those 16.

*Output moves forward only.* Claude Opus 4.8, like the other earlier models, writes properties in the sequence the schema lists them, required and optional alike. It may pass over an optional property, and once a later property is written, the skipped one cannot be added.

*The schema is what gets kept.* Under the feature's qualified zero data retention (ZDR) eligibility, with restrictions for Covered Models, prompts and outputs are not stored. Only the JSON schema is cached, for up to 24 hours after its most recent use. Because of the shared pipeline, this covers strict tools as well.